**Questions and Answers: What root-cause-capa Withholds and What It Still Delivers**

These answers cover the root-cause-capa skill in Anthropic's Claude for Manufacturing plugin, which investigates a nonconformance report (NCR) and drafts an 8D corrective action report.

*What happens when system clocks cannot be reconciled?*
Claude is instructed to read each source's clock and the measured skew from the `## Plant context` block, then to check them against an event visible in two sources. Without that verification, the skill refuses correlation and requires a statement of the conclusions that survive, such as lot clustering, which needs no clocks.

*Which pattern check depends on that verification?*
Correlation with a maintenance event is gated on it. The other three computed checks are statistical process control drift on the relevant characteristic, over this run and prior runs, against computed limits and run rules; clustering by material lot, shift, operator, machine and tool change, each compared with its base rate; and recurrence, taken from the NCR's search at creation. A check that could not run is listed separately from one that came back clean, as the two are different states.

*When is the 8D itself withheld?*
Only two conditions block it. Either the NCR cites no requirement (`requirement_cited` null with `requirement_not_locatable` true), or its `approval_state` is not approved. The blocking condition must be stated, and the ranked candidates and evidence appendix are still produced in draft.

*How does a recurrence finding affect the report?*
It shapes D7, the part of the 8D that holds the system-level change. Where the recurrence check turned up a failed CAPA (corrective and preventive action), D7 must address why that earlier fix did not hold.